A surf forecast app still sends `"type": "web_fetch_20250910"` to the Messages API. Its roadmap asks for trimmed buoy reports, uncached readings and more control in agentic workflows, and the developer needs to know which version of Claude's web fetch tool covers them.

Each feature has a minimum version:

- Dynamic filtering, where Claude writes and runs code to filter fetched content, needs `web_fetch_20260209` or later. It is available with Claude 4.6 and later models and Claude Mythos Preview.
- The optional `use_cache` parameter, set to `false` to bypass the cache at the cost of higher latency, needs `web_fetch_20260309` or later.
- The optional `response_inclusion` parameter needs `web_fetch_20260318` or later.

Switching to `web_fetch_20260318` meets all three. On Microsoft Foundry, deployments hosted on Azure support only `web_fetch_20250910`, so none of these features is available there.